**Q: Can my remote MCP server read Claude's API key from a header I named myself, like our internal one?**

A: Only with Anthropic's approval. When a server uses a static credential, meaning an API key or bearer token that Claude sends on every call, it should read that value from a request header. Standard authentication names such as `authorization`, `x-api-key`, and `x-auth-token` work for every connector. Any other header name must be approved by Anthropic, so write to `mcp-review@anthropic.com` before building around it. If your server can accept one of the standard names, that route avoids the approval step entirely.